Browser-based Microsoft 365 sign-in can be forced in a third-party (3P) Claude Desktop deployment, in place of the native Company Portal or Windows account broker. The option arrived on 2026-07-07 with v1.19367.0. An administrator gets this behavior by giving the value `disabled` to the key `microsoftAuthBroker`.